Three steps make up the rollout plan Anthropic recommends for agentic coding: start with super users, launch with a hackathon, then scale through internal expertise. The sequence avoids two alternatives, which are deploying to everyone at once and running lengthy pilot phases. Its aim is to build expertise incrementally without losing momentum, as laid out in the article "How to scale agentic coding across your engineering organization."